Tomás, an IT administrator at a publishing house, keeps an Admin API key for his organization scripts. He tries it against the call that looks up a service account's membership in a workspace, and he cannot get it to work.

The cause is the credential type. Get Service Account Workspace Member, part of the Claude API's beta organization API (`GET /v1/organizations/workspaces/{workspace_id}/service_accounts/{service_account_id}`), does not accept Admin API keys. It needs an OAuth access token with the `org:admin` scope. There are two ways to get one. The first is to log in with that scope:

```bash
ant auth login --scope org:admin
```

The second is a workload identity federation (WIF) rule. Either way, Tomás sends the resulting token in the `Authorization: Bearer` header in place of his Admin API key.